**The `pincode_updated` session event**

`pincode_updated` is a Zoom Cobrowse SDK session event that the Form Completion Assistant quick start listens for, in the Zoom plugin of Anthropic's knowledge-work-plugins repository. The handler reads `payload.pincode`, writes it into the `pin-code` element and makes the help widget visible, so the customer can share the PIN with the support agent. An optional step can auto-dial support or show a phone number.

```javascript
session.on("pincode_updated", (payload) => {
  document.getElementById("pin-code").innerText = payload.pincode;
  document.getElementById("help-widget").style.display = "block";

  // Optional: Auto-dial support or show phone number
  showSupportContact(payload.pincode);
});
```